**Migration checklist item: our old Sonnet code explicitly opts out of thinking. What replaces that line for Claude Sonnet 5.6?**

Delete the `thinking` field (`Thinking` in C# and Go) and start with `low` effort. Adaptive thinking is always on in Claude Sonnet 5.6, and a thinking type of `"disabled"` or `"between_tools"` returns a 400 error at every effort level. Effort, which scales how many tokens Claude spends, is your main control over thinking and cost.

```python
client = anthropic.Anthropic()

response = client.messages.create(
    model="claude-sonnet-5-6",
    max_tokens=4096,
    messages=[{"role": "user", "content": "Summarize this changelog entry: fixed CSV export."}],
    output_config={"effort": "low"},
)
```

This Python SDK request has no `thinking` argument. At `low`, Claude Sonnet 5.6 uses fewer tokens but checks its work less, and thinking counts toward `max_tokens`, so leave room for it.